Claude Platform on AWS gives AWS customers an Anthropic-operated way to use Claude. Charges are billed through AWS Marketplace, and access to features typically comes the same day. It stands as an alternative to Amazon Bedrock's `bedrock-runtime` endpoint, which serves Claude through the `InvokeModel` and `Converse` APIs. For those who use Bedrock already, a migration guide is available.